**Q: I spotted something called Overstappen.nl in the Claude marketplace, but the page is all in Dutch. What is it?**

Overstappen.nl is a plugin listed in the Claude marketplace. Its listing says that it helps you compare Dutch energy contracts directly in your chat; the original wording is "Overstappen.nl helpt je Nederlandse energiecontracten rechtstreeks in je chat te vergelijken." The tagline reads "Vergelijk en bespaar op je vaste lasten", which translates as "compare and save on your fixed costs". The contracts in question are for Dutch energy, and the listing mentions electricity and gas rates from major Dutch suppliers among its features.